# Append-only code and preserved thinking

Append-only describes an integration that leaves earlier content untouched and sends any update at the end of the conversation. It's the long-term fix for the Claude API's 400 error that a thinking block "is bound to a different conversation", which preserved thinking raises when content before a block has changed. The code must actually stop making the change; while it continues, brand-new conversations can hit the error too, not only those that have already failed.